**Glossary: support and upkeep terms for Claude Models on Google Cloud (Anthropic managed)**

**Claude Models on Google Cloud (Anthropic managed).** The Claude API, run by Anthropic and reached through your Google Cloud project. It is distinct from Claude Models on Google Cloud (Google managed), the other Google Cloud offering.

**Support channels.** This product has two. One is Anthropic Support, for Claude itself. The other is Google Cloud Support, for everything to do with the Google Cloud account, access, and billing.

**Google Cloud Support.** Found at https://cloud.google.com/support. For this product its coverage is your Google Cloud account, your access, and your billing.

**Anthropic Support.** The channel for Claude, including models, API errors, and rate limits.

**Google Cloud Marketplace.** The storefront at https://console.cloud.google.com/marketplace where you subscribe to the **Claude Models on Google Cloud (Anthropic managed)** listing. After the purchase, you return there to manage the subscription and billing. A billing dispute or question goes to Google Cloud Support.

**`anthropic-managed-claude.cloudpartnerservices.goog`.** The Marketplace service that attributes a project's usage to your subscription. It is enabled once per project, alongside `claude.googleapis.com`, which serves the API.

**Model retirement.** As safer and more capable models launch, Anthropic regularly takes older Claude models out of service.

**Model deprecations page.** Anthropic's list of all API deprecations, along with recommended replacements, published at https://platform.claude.com/docs/en/about-claude/model-deprecations. Consult it when choosing which model to move to from an older one.